Four plans, Free, Pro, Max, and Ultra, have Claude remembering context from the start with no opt-in required, whether the user is on web, desktop, or mobile. Two qualifications apply: sensitive topics such as health are not saved unless the user switches that on, and iOS and Android users receive the most recent updates only on the newest version of the mobile app. Anthropic set out these defaults for Claude's memory on August 25, 2026.